An agent that captures at 1366x768 can carry 25 screenshots in one Claude API request without an image dimension problem, because anything up to 1920x1080 fits. An agent with larger captures has to check. Beyond 20 images per request, every image faces a stricter limit on width and height. If a computer use application's screenshots are over that limit, it should resize them ahead of their first send, or, when it prunes older screenshots, do so frequently enough that no request exceeds 20 images.